An accountant has rebuilt his firm's website at a new address. Links to the old domain, including deep ones to individual pages, are printed on brochures and saved in clients' bookmarks. He is also unsure that the new site is final and does not want to be locked in.

The Domain for Anything by WeInc plugin for Claude can move an old domain to a new site while keeping every path. A path is the part of a web address that follows the domain name, so it is the part that identifies an individual page. The choice can also be revised: the user can change where a domain points, or disconnect it, at any time. The plugin's tools include `point_my_domain` and `disconnect_my_domain`, and the accountant makes his requests to Claude in chat.